**Set Workspace Rate Limits (Claude API, beta)**

Set Workspace Rate Limits is a `POST` endpoint among the Claude API's beta organization Workspaces calls. It sets or clears rate-limit overrides, and each call acts on one rate-limit group in a workspace. Its path has two parameters, `{workspace_id}` and `{rate_limit_id}`, with the segment `rate_limits` between them.

```
POST /v1/organizations/workspaces/{workspace_id}/rate_limits/{rate_limit_id}
```